**Keeping progress between slash command runs**

Resuming a workflow, placing safety checkpoints in it, keeping its progression clear and preserving state across commands all come from one technique in Claude Code: have a slash command save state to a file that subsequent commands open and read. A deployment sequence, for instance, can record its status in `.claude/deployment-state.local.md`. Anthropic's plugin-dev plugin calls this the state-carrying workflow, in the `advanced-workflows.md` reference of its command-development skill.